Dmitri, a hobbyist programmer who builds home automation scripts on weekends, likes to know how the parts of his setup connect. Before texting Claude Code from his Mac's messaging app, he asks a simple question: is there a relay service somewhere in the middle, and will he have to sign up for a key?

For the iMessage plugin for Claude Code, the answer to both is no. The plugin reads the Mac's local `chat.db` directly, and it sends replies through AppleScript. Its marketplace listing on claude.com describes the plugin as having no external servers and no tokens, and as fully local. Dmitri therefore has no relay to host and no token to paste in. His setup steps after installation are to grant his terminal Full Disk Access in macOS System Settings and then run `/imessage:configure`.